**What's the actual difference between `.or_unset()` and `.or_null()`? Both seem to deal with `None`, so I figured they were interchangeable.**

They put different things on the wire. Both come from the `anthropic::OptionExt` import in the Anthropic Rust SDK (beta), and both let you pass an `Option` to the setter of a nullable field.

```rust
use anthropic::OptionExt;
```

When the value is `None`, `.or_unset()` omits the field from the request entirely. `.or_null()` instead sends an explicit `null`, and that often clears a stored value. So if `None` in your program means "I have nothing to say about this field", call `.or_unset()`. Reserve `.or_null()` for cases where you really intend to send `null` to the Claude API.